"Claude Corps: How to Become a Host Organization" is an on-demand Anthropic webinar for nonprofits. It walks through what hosting a fellow looks like in Claude Corps, Anthropic's program that places AI-trained, early-career fellows in mission-driven organizations. The session covers what Anthropic and CodePath will provide to host organizations, what is asked of hosts, and how to apply, and it includes an open Q&A.